**Download File (Claude API, beta Files API)**

Download File is the operation in the Claude API's beta Files API that downloads a file. It is a `GET` request to `/v1/files/{file_id}/content`, where `{file_id}` stands for the ID of the file being downloaded. Of the five operations in the beta Files API, only this one has a path that ends in `/content`.

```http
GET /v1/files/{file_id}/content
```